**Q: I set up a log alert that greps for `REVIEW-CYCLE-INCOMPLETE` on my scheduled repository reviewer, copied from the notebook output. It has never fired. Good sign?**

The silence tells you nothing, because that string cannot appear in a scheduled log. The Claude Cookbook's scheduled repository reviewer (Claude Agent SDK, Python) has two forms: a notebook that runs the first two cycles by hand, and the companion script `scheduled_review.py` that a scheduler invokes once per cycle. Both print greppable marker lines, but the names differ. The script's markers say `REVIEW-RUN` where the notebook's say `REVIEW-CYCLE`, and the notebook's markers never appear in a scheduled log. Base the alert on the script's `REVIEW-RUN` lines, and read the script to confirm their exact text.